A property-management platform has 14 regional offices, each with its own private network and maintenance-request MCP server. The architect's draft gives every office a dedicated route for Claude agents, and she wants to check that the plan fits before anyone builds it.

The feature in question is MCP tunnels on Claude Platform, in research preview with access by request, which route traffic to MCP servers in a private network. An organization can have up to 10 active tunnels. Fourteen dedicated tunnels active at once would exceed that number.

Although each tunnel belongs to a workspace, the limit of 10 is set for the organization, so she counts the tunnels other teams already have active as well. She revises the design to stay within 10 active tunnels. Creating and archiving tunnels in the Claude Console both require the organization's admin role.